**Q: I work in revenue operations rather than direct selling. Am I right that the D&B Hoovers connector for Claude is meant for roles like mine too?**

Yes. Revenue operations is named explicitly in the Claude marketplace listing for D&B Hoovers, the connector that gives Claude access to D&B commercial intelligence. The listing says it is built for five kinds of work: prospecting, account planning, sales research, revenue operations and solution engineering. As for the benefit, the listing claims that D&B Hoovers "helps teams move from signal to insight to action faster," and it attributes this to AI-powered workflows and trusted commercial intelligence. That speed claim is the listing's own description of the product.